Up to 50 GB in total, spread over as many as 1,000 files of at most 5 GB apiece, is what Claude can save from a single call to a managed MCP server in a Code session, given Claude Desktop on 3P version 20.12914.0 or later. The general ceilings, in force from 19.56994.0, are 500 MB for a saved file and 499 MB for a sent one. Gmail, Google Drive, and Microsoft 365 accept only smaller files than that 499 MB sending limit.